**Q: Honestly, some of these "new" AI laws look like old rules with AI pasted on. Does reg-gap-analysis account for that, so I don't get the entire statute handed back to me?**

It does. The reg-gap-analysis skill (ai-governance-legal plugin, anthropics/claude-for-legal) observes that some "new" AI laws largely restate existing legal principles applied to AI, and it names consumer protection, anti-discrimination and sectoral risk management as examples. It also says that other laws are genuinely new obligations, so the observation doesn't hold for all of them. While scoping a regulation, Claude is told to "Identify the delta from what you already do, not the full text of the law." The delta is the difference between the law's requirements and the company's existing practice.